# Code Review: A Data Analyst Agent Definition

**Submitted code** (Python, Claude Managed Agents, where an agent pairs a model with a system prompt and a set of tools):

```python
agent = client.beta.agents.create(
    name="cookbook-data-analyst",
    metadata={"anthropic_cookbook": "claude-cookbooks/data-analyst-agent"},
    model="claude-sonnet-5-5",
    system="You are a data analyst. Make a report with charts.",
    tools=[
        {
            "type": "agent_toolset_20260401",
            "default_config": {
                "enabled": True,
                "permission_policy": {"type": "always_allow"},
            },
            "configs": [
                {"name": "web_search", "enabled": False},
                {"name": "web_fetch", "enabled": False},
            ],
        }
    ],
)
```

**Tools: approved.** The toolset contains `bash`, `read`, `write`, `edit`, `glob`, `grep`, `web_fetch`, and `web_search`, eight in total. Settings in `default_config` reach all of them, while `configs` entries take precedence for the tools they name. Disabling the two web tools suits an offline analysis and leaves six running under `always_allow`.

**Metadata: optional.** This entry tells Anthropic which cookbook the agent came from and is safe to remove.

**System prompt: changes requested.** In the Claude Cookbook data analyst example, which runs on `claude-sonnet-5-5`, most of the output quality comes from the system prompt, and this one says very little. The cookbook's prompt asks for narrative structure and findings backed by specific figures. It also spells out how to place several plotly charts in a single HTML file. Please add those chart instructions:

```text
## Charts
- Build each chart as its own `go.Figure()`, embed with
`fig.to_html(include_plotlyjs=False, full_html=False)`, and load plotly
from the CDN once in <head>.
```

Each chart is then a separate figure, and the page loads the library a single time.